**Decision guide: which List call to use in the Anthropic Go SDK's beta organization services**

An inventory report written in Go with the Anthropic SDK (anthropic-sdk-go) has to pick the right `List` method and the right element type. For Claude Code RBAC (role-based access control) group managed settings and for ClaudeTag Slack channels, Slack workspaces and bundles, every `List` method returns a cursor-paginated `pagination.PageCursor`. All of them live under `client.Beta.Organization` and are beta.

**You want Slack channels.** Call `ClaudeTag.SlackChannels.List` with `anthropic.BetaOrganizationClaudeTagSlackChannelListParams`. It sends GET /v1/organizations/claude_tag/slack_channels and yields `*pagination.PageCursor[anthropic.BetaClaudeTagSlackChannel]`. The elements are the type that `SlackChannels.New` returns a pointer to when it posts `anthropic.BetaOrganizationClaudeTagSlackChannelNewParams` to the same path.

**You want Slack workspaces.** Call `ClaudeTag.SlackWorkspaces.List` with `anthropic.BetaOrganizationClaudeTagSlackWorkspaceListParams`. The request is GET /v1/organizations/claude_tag/slack_workspaces, and the result is `*pagination.PageCursor[anthropic.BetaClaudeTagSlackWorkspace]`.

**You want an overview of per-group Claude Code managed settings.** Call `ClaudeCode.ManagedSettings.RBACGroups.List` with `anthropic.BetaOrganizationClaudeCodeManagedSettingRBACGroupListParams`. It sends GET /v1/organizations/claude_code/managed_settings/rbac_groups. Here the element type differs from the single-item type, because the result is `*pagination.PageCursor[anthropic.BetaClaudeCodeRBACGroupManagedSettingsSummary]`.

**You need an `*anthropic.BetaClaudeCodeRBACGroupManagedSettings` for a known group.** Use `RBACGroups.Get` rather than `List`. It takes the `rbacGroupID` and an `anthropic.BetaOrganizationClaudeCodeManagedSettingRBACGroupGetParams` query, and it sends GET /v1/organizations/claude_code/managed_settings/rbac_groups/{rbac_group_id}.

If the report later triggers changes, the `Update` and `Set` methods of these services go out as HTTP POST, not PUT or PATCH.